# `Message::assistant` and `Message::user` after a tool round

`Message::assistant(content)` and `Message::user(tool_results)` are the two entries that the Rust client in the Model Context Protocol (MCP) "Build an MCP client" tutorial, docs version 2026-07-28, appends to the history once the tools have run. The first carries Claude's content blocks exactly as they arrived. The second is a single user message that holds every `tool_result` from that round. The next request to Claude follows immediately.

```rust
messages.push(Message::assistant(content));
messages.push(Message::user(tool_results));

content = self.request_model(&messages).await?;
```